When a run ends in an error result, a TypeScript Claude Agent SDK app still holds what a file rewind needs, because its loop captured the checkpoint ID and session ID before the exception. A connection or process failure produces no result message, so checking both IDs before rewinding is the pattern to follow. The try/catch is there because a single-shot `query()` throws once it has yielded an error result.

```typescript
try {
  for await (const message of response) {
    // capture checkpointId and sessionId here
  }
} catch (error) {
  console.error(`Session ended with an error: ${error}`);
}

if (checkpointId && sessionId) {
  // resume the session and call rewindFiles(checkpointId)
}
```